A market-research tool starts each job by sending a pile of uploaded reports and a definition of the desired result. Small jobs work; some larger ones fail with a 400, others with a 413.

These codes map to specific limits in Claude Managed Agents on creating a session with `initial_events`, the events supplied in the create request:

- More than one `user.define_outcome` event returns 400.
- A `user.define_outcome` that lacks a `rubric` returns 400.
- More than 100 file-sourced `document` content blocks returns 400.
- A request body over 32 MB returns 413.

The document limit counts across the whole list, so spreading 120 files over several `user.message` events in the same request still fails. A check before sending can cover all four: at most one outcome, a rubric on it, at most 100 file-sourced documents in total, and a body within 32 MB.